`workdir="/workspace"` in Anthropic's Python webhook sample for self-hosted Claude Managed Agents workers (beta) names the worker's working directory:

```python
client.beta.environments.work.worker(workdir="/workspace")
```

Create that directory on the handler host before you start the handler, and make sure that the handler's user can write to it. On macOS, `mkdir` can't create `/workspace` because the root volume is read-only. Create `~/workspace` there and pass the full path that `echo ~/workspace` prints, since the SDK doesn't expand `~`.